Retrying a Helm install of a Claude Platform MCP tunnel (research preview) after the setup component fails takes two cleanup commands, since hook resources fall outside what Helm manages. Run `helm uninstall mcp-tunnel -n mcp-tunnel`, then `kubectl -n mcp-tunnel delete job mcp-tunnel-setup`. Before deleting, you can read why setup failed with `kubectl logs job/mcp-tunnel-setup -n mcp-tunnel`. The leftover resource is the pre-install hook Job named `mcp-tunnel-setup`.